**CSS-only or Motion: which animation tool Claude is told to use**

An HTML page and a React app call for different animation tools in Anthropic's design guidance for Claude. With HTML, Claude is told to put CSS-only solutions first. With React, it is told to use the Motion library, on the condition that Motion is available. In both cases the guidance prefers a single carefully orchestrated page load, with reveals staggered through `animation-delay`, to micro-interactions scattered around the interface. These rules form the motion part of the `<frontend_aesthetics>` sample system prompt, intended for models like Claude Opus 4.5 and Claude Opus 4.6.